**The `artifact_type` field of Get artifact metadata**

`artifact_type` is returned by the Claude API compliance endpoint `GET /v1/compliance/apps/artifacts/{artifact_version_id}` and states what kind of artifact the version is. The value is a MIME-like string, with `application/vnd.ant.code` as one example. The field's type is string or null, so code that parses the response must handle a null value as well as a string.